# Team briefing: Claude Platform releases of October 20 and 21, 2026

**To:** engineers maintaining Claude integrations

A new Claude API version, `2026-10-21`, came out on October 21. Whether a service picks it up by default depends on the client release it has installed. These releases send it by default:

| Client | Version |
|---|---|
| Python SDK | 2.0.0 |
| TypeScript SDK | 1.0.0 |
| C# SDK | 13.0.0 |
| Go SDK | 2.0.0 |
| Java SDK | 3.0.0 |
| PHP SDK | 1.0.0 |
| Ruby SDK | 2.0.0 |
| `ant` CLI | 2.0.0 |

The numbers differ by language, so a major version of 2 does not mark the change everywhere. Java crosses over at 3.0.0, C# at 13.0.0, and TypeScript and PHP at 1.0.0.

Plan for two kinds of work when upgrading to any release in the table. One is the move to the new API version. The other is a set of breaking changes in the SDKs and the CLI themselves, unrelated to the API version. The license also changes with these releases, from MIT to Apache 2.0.

Teams that serve outside customers should know about an addition to user profiles, the feature that tells Anthropic which end customer an API request is for. As of October 21, profiles include `enforcement_status` and `enforcement_actions`, which show whether Anthropic has restricted or banned that customer. To collect the profiles under an open restriction or ban, use the `enforcement_status[]` filter when listing them.

One status change applies to Claude Enterprise organizations: inference hooks have been out of beta for them since October 20.